**Pausing a cloud task or starting it early**

To stop a Claude Code cloud scheduled task for a while without losing its setup, turn off the on/off switch at the top of its detail page; the configuration is retained, and runs resume only after the switch is on again. To get a run right away, ahead of the next scheduled time, click **Run now** on the same page. The feature, once named routines, is a research preview.